The `allowed_callers` list on a Claude API tool names the routes by which the tool may be invoked. `"direct"` means Claude calls it directly. A code execution value, for example `"code_execution_20260120"`, means the call comes from inside a code execution container. A tool can permit one route or both. Defaults vary by version for web search and web fetch: the `_20260209` versions allow only the code execution caller, and earlier versions use `["direct"]`.

```json
{
  "type": "web_search_20260209",
  "name": "web_search",
  "allowed_callers": ["direct", "code_execution_20260120"]
}
```